**Publication timing in the earnings-analysis skill**

The timeliness checklist of the earnings-analysis skill, in Anthropic's anthropics/financial-services GitHub repository, sets a publication window for an earnings update, the report written after a company releases its quarterly results. It calls for the report to be published within 24-48 hours of the earnings release. When publication comes later than 48 hours, the checklist says the report should be acknowledged as a "delayed reaction".